**Sending Claude Code's Google Cloud requests to a gateway address**

Claude Code assembles the base URL for Claude Models on Google Cloud (Anthropic managed) out of three pieces: project, location, and workspace ID. To send requests somewhere else, such as an LLM gateway, you can substitute a different base address. Claude Code adds the API path itself, `/v1/messages` being one example, onto the end of that address. The optional environment variable that performs the substitution is `ANTHROPIC_GOOGLE_CLOUD_BASE_URL`.